To look up something saved in an earlier session, a Claude Managed Agents agent searches and reads a directory, just as it would for any other file. Its ordinary tools do the work (`read`, `write`, `edit`, `glob`, `grep` and `bash`), with no memory-specific tool involved. The directory represents an attached memory store, the public beta feature for text documents that persist between sessions. Whether it is backed by a FUSE mount (cloud sandboxes) or a synced local copy (self-hosted sandboxes), its location in the container is `/mnt/memory/<store-name>/`.